The audit checklist of Anthropic's eval-audit-and-sweep skill includes the item "Harness tested on known-good and known-bad". Claude checks whether the eval harness has been run on two references: a model or oracle that should score near 100%, and a random or null baseline that should score near chance. The checklist reads the outcomes this way: if the oracle doesn't pass, the harness or grader is broken, and if random doesn't fail, the grader is too lenient.